# Worked example: bringing a large MCP server into Claude Code

A developer wants Claude Code to use an MCP (Model Context Protocol) server that requires pre-configured OAuth credentials, offers many tools, and returns long results.

**Credentials.** Adding the server with `--client-secret` would bring up an interactive prompt. She avoids it by exporting the OAuth client secret as `MCP_CLIENT_SECRET` first.

**Tool loading.** `ENABLE_TOOL_SEARCH` controls MCP tool search. Unset or `true`, it defers MCP tools, except in certain cases that keep tool search off, and `false` would load them all upfront. She wants a threshold instead. Plain `auto` turns tool search on when definitions reach 10% of the context window, and the form `auto:N` sets a custom percentage, so she picks `auto:5`.

**Response size.** `MAX_MCP_OUTPUT_TOKENS` caps the tokens in an MCP tool response at 25000 by default. She raises it.

```bash
export MCP_CLIENT_SECRET="your-client-secret"
export ENABLE_TOOL_SEARCH="auto:5"
export MAX_MCP_OUTPUT_TOKENS=40000
```

**Which rule governs each result?**

| Result | Tool declares `anthropic/maxResultSizeChars` | Outcome |
|---|---|---|
| Text | Yes | The tool's declared character limit applies |
| Image | Yes | `MAX_MCP_OUTPUT_TOKENS` (40000 here) still applies |
| Successful text of 60,000 characters | No | Saved to a file |

The last row is the one her change cannot affect. Claude Code saves any successful text result longer than 50,000 characters to a file when the tool lacks the annotation, whatever value `MAX_MCP_OUTPUT_TOKENS` holds.